**How a Claude Managed Agents session communicates**

Claude Managed Agents uses an event-based model of communication. A developer does three things with a session: opens a stream to follow it, sends events to direct it, and answers it when it pauses for input. The session event stream is a beta feature, enabled by the beta header `managed-agents-2026-04-01`.

Events travel in both directions, and the two directions carry different kinds of event.

The outbound direction, from your application to the agent, has two kinds:

- `user.*` events start a session and steer it as it progresses. A `user.message` carrying a text instruction is one example.
- `system.message` events append system-level context.

The inbound direction, from the session to your application, has three kinds: session events, span events and agent events. Together they report the state of the session and the progress of the agent. An `agent.message` brings response text, and a `session.error` reports an error.

The type strings of these events share one naming convention, `{domain}.{action}`. The part before the dot is the domain and the part after it is the action. In `user.message` the domain is `user`, which marks it as something you send. In `agent.message` the action is the same but the domain is `agent`, which marks it as something you receive. In `session.error` the domain is `session` and the action is `error`.